**Loading long conversations in remote VS Code windows**

Claude Code 2.1.334 improved how fast long conversations finish loading in Anthropic's VS Code extension when it runs in a remote window, meaning over SSH, in WSL or in a container. The changelog states two conditions for this improvement: the user is on a Pro or Max plan, and no mods are installed.